# Lab exercise: plot your own Claude effort baseline

**Goal.** Produce a curve of score against cost for one Claude model. Any multimodel design, meaning one that brings in a second model, must beat this curve, so build it first.

**Background.** The Claude API's effort parameter governs the model's thinking, tool calling and self-verification.

**Procedure.**

1. Draw a sample of tasks from your real traffic.
2. Choose two or three effort levels.
3. Open a new session for each level. Changing top-level effort partway through a session invalidates the prompt cache and skews the comparison.
4. Record the score and cost per task, then plot one point per level.

**Reference shape A: steep.** Claude Opus 5.5 on Anthropic's SWE-bench Pro subset:

| Effort | Solved | Cost per task |
| --- | --- | --- |
| `low` | 87.4% | $0.11 USD |
| `medium` | 92.8% | $0.21 USD |
| `high` | 95.3% | $0.29 USD |
| `xhigh` (single run) | 96.7% | $0.74 USD |

Claude Sonnet 5.5 shows the same tradeoff on that subset: `medium` scored about 7 points under its default, `high`, for about 59% of the cost per task.

**Reference shape B: flat, then rising.** Claude Fable 5.2 on DeepResearch Bench II:

| Effort | Rubric score | Cost per task |
| --- | --- | --- |
| `low` | 54.5% | $1.49 USD |
| `medium` | 55.0% | $2.16 USD |
| `high` | 57.7% | $4.82 USD |

Here `medium` is not measurably above `low`. Claude Fable 5.1 scored 60.5%, 60.5% and 63.0% at the same three levels. Scores and costs are not comparable between the two benchmarks.

**Write-up.** State which shape your curve resembles. On research tasks the effect of effort varies, so the curve has to come from the model you ship.